`otlp_endpoint`, `otlp_headers`, and `otlp_resource_attributes` are the keys that configure an OpenTelemetry collector in direct-provider deployments of Claude for M365 (the Excel, PowerPoint, Word, and Outlook add-ins), which authenticate against Amazon Bedrock, Google Cloud Vertex AI, Microsoft Foundry, or a gateway. `otlp_endpoint` is the HTTPS base URL, and one trailing slash is stripped from it. `otlp_headers` optionally supplies authentication headers. `otlp_resource_attributes` optionally adds attributes to the resource of every span and log record. Both optional keys use this format:

```text
key1=value1,key2=value2
```